Dmitri administers accounts for the software team at a freight company. A developer has asked him to let an AI agent into the platform where the team builds and releases its code, and his first question is how the agent would prove who it is.

The platform is CloudBees Unify, and the agent would reach it through the CloudBees Unify MCP Server, a connector listed on the Claude marketplace. The listing answers his question directly: "Agents authenticate with the same sign-in used for the web interface." Authentication here means establishing identity before the agent works with the platform.

In practice, the sign-in that Dmitri's colleagues already use to open CloudBees Unify in a browser is the one that agents use through the connector. He can tell the developer that agent and web interface share one sign-in method.